An agent with four tools needs a fifth for one job. In Claude Managed Agents (beta), sending only the fifth tool in the session's override would leave the session with that tool alone, because supplied values replace the agent's configuration and are never combined with it. The correct request names all five. This replace-in-full rule governs `tools` and every other field set to a value in an `agent_with_overrides` object at session creation.